**Q: I'm deep in a migration in Claude Code and nearly out of room, but I can't afford to lose the thread. What are my options?**

Run this command:

```
/compact
```

It summarizes the conversation so far into a short recap, which frees space in the context window (the maximum amount of text the model can consider at once) while preserving the essential context. `/compact` is meant for your situation: you are mid-task and need to keep going. Claude Code also auto-compacts when you get close to the limit, so you will rarely hit a hard wall. Avoid `/clear` here, since it removes the chat history entirely and cannot be undone.